**`/goal` check-ins in Claude Code 2.1.236**

`/goal`, the Claude Code command associated with a session's goal, gained automatic check-ins in version 2.1.236. The change applies when a session is idle and its goal is parked behind long-running background work. Such a session now checks in automatically after 30 minutes (then 1h, 2h), where before it waited for the user to return.